A Claude Managed Agents session with a mounted GitHub repository shows the agent a name, a description and a sandbox path for each skill found under `.claude/skills`. The fuller content comes into play once a task fits one of those skills. Then the agent opens the skill's main file and whatever scripts or resources accompany it. Anyone who has written an uploaded custom skill already knows how to write that file, because the format is identical: it is `SKILL.md`.